**`bashEditDiffEnabled` on SMB mounts**

`bashEditDiffEnabled` is the Claude Code setting that keeps the file diff for Bash commands on SMB (`cifs`) mounts. Claude Code 2.1.359, released January 5, 2027, changed Bash commands to skip that diff on such mounts on Linux and WSL. The reason was that the diff could make `mv` or `git gc` fail there and lose files. Setting the option to true keeps the diff:

```json
{
  "bashEditDiffEnabled": true
}
```